**Is the `anthropic-version` header optional? A coworker's curl examples all include it, but our SDK-based service never mentions it and works fine.**

It is required on every Claude API request, and both of your observations are consistent with that. The `anthropic-version` request header tells the Claude API which version of the API your request targets. When you build the HTTP request yourself, as your coworker does with curl, you must add the header:

```
anthropic-version: 2026-10-21
```

Your service works without any visible header code because Anthropic's client SDK sets `anthropic-version` for you. The header still goes out with the request, but you don't have to write it. Add it by hand only in code that calls the Claude API without the SDK.